A finance controller has an annual report to file, has not run it past a lawyer, and does not know what to bring to one. For users whose role is Non-lawyer, the entity-compliance skill in the corporate-legal plugin (anthropics/claude-for-legal) has Claude supply a brief when a filing has not been reviewed. It covers:

- The entity, jurisdiction, filing type and due date.
- The tracker's record of the last filing: date, fee, and officer/director information last reported.
- Open questions: whether officer/director information is still accurate, and whether the registered agent or principal office has changed.
- What could go wrong: out-of-date officer information, a missed deadline triggering franchise tax or dissolution, or a fee calculation error.
- What to ask: whether a filing is actually needed this year, whether charter amendments or officer changes need reflecting, and who should sign.